**Keeping a hook in a plugin while making it harder to edit**

An administrator may want a hook to stay inside a force-enabled Claude Code plugin without leaving it editable in a developer's `~/.claude/plugins` copy. The goal is for Claude Code to run the plugin from a protected location. Three things accomplish that: the marketplace sits on every machine in a directory, with parents, that is writable by an administrator alone; the marketplace refers to the plugin with a relative path; and managed settings name the directory with an absolute path under `extraKnownMarketplaces`.